Reviewing her first agent for a library catalogue, Fatima notices that her history list holds the patron's question and the function outputs, but nothing that Claude itself said or requested. The tool use loop in the Claude Cookbook recipe "Tool search with embeddings" (November 24, 2025) shows where the missing step goes. It appends each response to the message history as an assistant message right after the API call and before it checks the stop reason, so the next request carries the full conversation. In the Python SDK:

```python
messages = [{"role": "user", "content": user_message}]

# after each messages.create call
messages.append({"role": "assistant", "content": response.content})
```

Fatima stores the whole of `response.content`, including `tool_use` blocks, and the tool results follow as a user message. The recipe calls `claude-sonnet-5-5` with the beta header `advanced-tool-use-2025-11-20`.